To make an existing AWS KMS key available on Claude Platform on AWS, sign in to the Claude Console via AWS and open the Data retention page. Switch the top dropdown to **Organization** in case the section you need isn't showing. Click **Add key**, type a **Display name**, and choose the key under **KMS key ARN**; a key missing from the list can be pasted in through **Enter ARN manually**. Click **Add**. All of this happens under **Encryption keys**, where CMEK (customer-managed encryption keys) keys are added.